# Choosing matchers for a Claude API federation rule

The `match` object of a Claude API federation rule lists the conditions that a verified JWT must satisfy before the rule mints an access token. Every populated field has to pass.

| Need | Field | Behavior |
|---|---|---|
| Pin the `sub` claim | `subject_prefix` (max 1024 characters) | Exact match, or a prefix match when the value ends with `*` |
| Compare top-level string claims | `claims` | Exact `{claim: value}` pairs, string values only |
| Test non-string claims, or express logic the other fields cannot | `condition` (max 4096 characters) | CEL expression that evaluates to a boolean |
| Override the expected audience | `audience` (max 1024 characters) | Exact match on `aud`, or on any element when `aud` is an array |

Start with `subject_prefix`, `claims` or `condition`, since at least one of them is required. A wildcard-only prefix like `*` does not count. Nor does `audience` alone, or an `iss` entry in `claims` equal to the issuer's own `issuer_url`.

A value such as `repo:my-org/my-repo:ref:refs/heads/main` has no trailing `*`, so it matches only that exact subject. A `condition` may reference only the `claims` variable, and a constant-true expression such as `true` gets a 400.

Omitting `audience` does not skip the audience check: the JWT's `aud` must then equal Anthropic's expected audience for the issuer.

The issuer narrows the choice further. On GitHub Actions, GitLab, Buildkite, Terraform Cloud and Google, which are well-known shared issuers, the rule must constrain tenant identity. Use an identity-bearing claim, a tenant-pinning prefix such as `repo:YOUR_ORG/...`, or a CEL condition that references an identity claim such as `claims.repository_owner`.